Before a board meeting, a founder is weighing an expensive software contract. She knows the sticker price, but she also needs to see how much faster cash would leave each month and how much sooner it would run out.

The `budget-impact` command in the chief of staff agent example of the anthropics/claude-cookbooks repository asks Claude for a comprehensive analysis in six parts:

```
1. Total cost (one-time and recurring)
2. Impact on monthly burn rate
3. Change in runway (months)
4. ROI analysis if applicable
5. Alternative options to consider
6. Risk factors
```

Burn rate is the cash spent per month, and runway is how long the cash lasts, so items 2 and 3 answer her two questions. Return on investment (ROI) is requested only where it applies. The last two items cover other options and risks.